**Q: Who spoke for GitLab when Claude Enterprise was announced, and what did they say?**

The speaker was Taylor McCaslin, Product Lead for AI and ML Tech at GitLab, quoted in Anthropic's September 10, 2024 announcement of the Claude Enterprise plan. McCaslin said: "Claude offers our team members a tool that feels like an extension of their work and expertise, allowing us to take on more complex tasks and deliver greater impact while ensuring GitLab's IP remains private and protected." Anthropic featured GitLab as one of its early customers that had used Claude for Work.